Authentication for Claude on Microsoft Foundry has two forms in C#. One is explicit credentials, and the other is a call to `DefaultAnthropicFoundryCredentials.FromEnv()`. Whichever you pick, the credentials go to the client that the Anthropic C# SDK supplies for this platform in its own NuGet package. The package is `Anthropic.Foundry`, and the client class is `AnthropicFoundryClient`.